The Linux Foundation CRA stewardship framework is the arrangement under which the Model Context Protocol (MCP) project is supported for the EU Cyber Resilience Act (CRA). The MCP project publishes software, the official SDKs included, that is ultimately intended for commercial activities. The Linux Foundation also offers CRA guidance for open source projects, explaining what the CRA asks of projects like MCP.